Matching a workload to an effort level below `xhigh` on Claude Opus 4.8 starts with asking what matters most, since the effort parameter exchanges intelligence for token savings. If you want an even balance of tokens and intelligence, choose `high`. If cost is the concern and some loss of intelligence is acceptable in return for fewer tokens, choose `medium`. If the task is brief and well scoped, or latency counts and intelligence is not sensitive, that is what `low` is kept for.